A team can keep a model for only its hardest calls, or it can run that model throughout a whole product. Anthropic says, on its page for the on-demand webinar "Production-Grade Agents on Claude Sonnet 5: Live with Zed and ClickHouse", that the second approach is open to teams doing long-running, high-volume agent work with one model in particular. The page credits that model with top-tier intelligence and a price-to-performance ratio that permits product-wide use, and the model it names is Claude Sonnet 5.